A helpdesk technician admits to pasting a password into a Claude Enterprise chat while troubleshooting, and the security administrator realizes he learned of it only by luck. He wants an alert next time. Fortinet's data security posture management integration with the Claude Compliance API monitors and analyzes user interactions within Claude Enterprise, including prompts and uploaded files. It detects potential exposure of sensitive data such as PII (personally identifiable information), PHI (protected health information), CHD (cardholder data), and authentication data, and it provides visibility, alerting, and auditability for AI usage.

To get it running, he asks the organization's Primary Owner to enable the Compliance API, an action no other role can take, from Organization settings > API. An access key is created there with "+Create key", and the Fortinet setup guide describes the connection.